**Exact or prefix matching on a JWT subject**

An Anthropic federation rule, which binds an external OIDC identity to Anthropic, can restrict which subjects it accepts by testing the verified JWT's `sub` claim. A trailing `*` turns the test into a prefix match, and any value without one must equal the claim in full. A value like `repo:my-org/my-repo:ref:refs/heads/main`, the documented example, accepts only that exact subject. Despite defaulting to exact comparison, the field is called `subject_prefix` and sits under the rule's `match` conditions.